A backend engineer at a logistics startup watches the token count on every request. He worries that giving Claude several bundles of task-specific instructions will mean paying for all of them on every call, even when a request needs only one.

The Claude Skills Cookbook, in Anthropic's anthropics/claude-cookbooks repository, addresses this concern in its list of key features. Skills are packages of instructions, executable code and resources that Claude can discover and load dynamically. The cookbook describes them as using a Progressive Disclosure Architecture: skills load only when needed, which optimizes token usage. For more on keeping usage down, the engineer can open the cookbook's second notebook, `notebooks/02_skills_financial_applications.ipynb`, which includes token optimization strategies.